Custom content documents, part of the Citations feature of the Claude API, use the same citation model as `search_result` content blocks. In that model a citation covers a range of text blocks. For a `search_result` block, which supplies your own content with a `source` and `title`, the range is reported through `start_block_index` and `end_block_index`, and the way you split the content into blocks determines how fine the citation boundaries are.